**Briefing Claude Opus 5 for agentic coding**

Claude Opus 5 does its best agentic coding under two conditions: the complete task specification arrives up front, and the model is then left to run. It carries tasks to completion rather than leaving stubs or placeholders behind. For a multifile feature, that means putting all the requirements in the initial request and letting the model work through them.